**`0x01000000` and color values in `Raster` cells**

`0x01000000` is a special value in the cells of a `Raster`, the element that a Claude Code mod uses for a grid of colored cells in the terminal. It means the terminal's default color. The number sits one above the range of ordinary colors, which are 24-bit RGB values written in hexadecimal. For instance, `0xc62828` is a red.

```javascript
const DEFAULT_COLOR = 0x01000000 // the terminal's default color
const RED = 0xc62828             // a 24-bit RGB value
```